**Q: Does Anthropic notify my app when a customer unlinks their Claude Console org? And if the status says Linked, can I treat them as good to bill?**

No on both counts. With linked billing (beta), Anthropic sends your app no notification when a customer unlinks. You find out when a customer-paid request for that customer is refused with a 403 error, or from the Link status on your User profiles page in the Console. A 403 isn't proof of unlinking, since it can also mean the customer can't be billed for another reason.

A Linked status says only that the link exists. A request can still be refused, for example when the customer is out of credit or has reached a spend limit.